**Finding what only the authors understand**

Some passages make sense to the people who wrote them and might still confuse anyone else. To catch these blind spots, a document can be handed to a fresh Claude instance that carries nothing over from the authoring conversation. That instance is known as "Reader Claude", and the procedure is Reader Testing, Stage 3 of the doc-coauthoring skill that Anthropic publishes in the anthropics/skills GitHub repository as `skills/doc-coauthoring/SKILL.md`.